Command handling and LLM integration in a Zoom chatbot both begin with the same webhook event. Whenever someone messages the bot or uses one of its slash commands, the app's webhook receives it. The `build-zoom-team-chat-app` skill, found in the Zoom plugin within Anthropic's knowledge-work-plugins repository, identifies this Chatbot API event as `bot_notification`.